**What null means in an organization's default model settings**

An organization that relies on the model Anthropic recommends has no model name to report, and one that keeps the model's own default effort has no level to report. The Compliance API expresses both cases as null in the `default_model` setting of GET `/v1/compliance/organizations/{organization_id}/settings`. The first case is a null `api_name`, which otherwise holds the default model as a string. The second is a null `effort_level`, whose other possible values are `low`, `medium`, `high`, `xhigh` and `max`.